The developer of a screenwriting assistant summarizes early drafts but preserves the last fifteen exchanges untouched, each containing pages of dialogue. After every summary, the conversation is barely smaller.

This is the trade-off in keep-tail compaction, the Claude API beta (header `compact-2026-09-04`, select models) that summarizes older turns and sends recent turns after the summary word for word. Kept turns go back to Claude at full length, so the more you keep, the less room the compaction frees. Only the messages before the cut point are replaced by a summary.

Since no API parameter controls the kept turns, the fix is to move the cut in application code. In this Python split, a smaller `KEEP_TURNS` puts more messages into the part that gets summarized:

```python
KEEP_TURNS = 2
split = -2 * KEEP_TURNS
older, recent = history[:split], history[split:]
```